**Q: Before I pitch this to my manager: what would Claude's code execution tool let us do, and is there any catch about data I should mention?**

The code execution tool on the Claude API gives Claude a secure, sandboxed container where it runs Python and Bash code during the conversation. With it, Claude can analyze data, perform complex calculations, build visualizations, create and edit files, process files you upload, and iterate on a solution.

The data point to include in your pitch is retention. Container data is retained for up to 30 days, so the feature is not eligible for zero data retention (ZDR). That eligibility status applies to the code execution feature itself, so state it alongside the list of capabilities.